**"Remove" for your own custom connector**

"Remove" takes one of your own custom connectors, a link to a remote MCP (Model Context Protocol) server, out of Claude. Go to your connectors and locate the "Connectors" section. Select the connector, open its three-dot menu, choose "Remove," and follow the prompts. An organization's connector on a Team or Enterprise plan is removed for everyone through a different option in Organization settings > Connectors.